**Matching a deployment to its HashiCorp Vault login**

The way a self-hosted Claude Managed Agents server is deployed decides how it logs in to HashiCorp Vault, and its `secret_store` block sets a single method. Compose stacks, host installs and the server Helm chart use `approle`. Only your own Kubernetes install, with a service account token in the server pod, can use `kubernetes`. For every other Vault login method, place Vault Agent next to the server, have it write its token to a file, and name that file in `token_file`:

```yaml
secret_store:
  type: hashicorp_vault
  address: https://vault.internal:8200
  prefix: cma-server/prod/
  token_file: /run/vault/token
```